**Does offboarding someone in Claude Platform shut off the workspace API keys they created? I assumed removing a person took all their keys with them.**

Removing a person doesn't stop a workspace key. This legacy type of Developer API key acts as no one, so it keeps working after the people who set it up have left. The key you're thinking of is a personal key, which acts as its owner and stops working when that person leaves the organization or is removed from it.

That gap is the reason to replace a workspace key: moving off it gives you better security and observability. Personal keys and service account keys are tied to an identity, so they don't outlive the person or service account that owns them.